**Mobile platforms in the Zoom plugin's Video SDK skill: a comparison**

The Zoom plugin, kept at `partner-built/zoom-plugin` in the anthropics/knowledge-work-plugins repository, contains a reference skill named `build-zoom-video-sdk-app`. The skill covers Zoom Video SDK, the Zoom product for building fully custom video sessions rather than actual Zoom meetings. Of its nine platform guides (Web, React Native, Flutter, Android, iOS, macOS, Unity, Linux and Windows), four concern mobile apps, and they fall into two pairs.

| Platform | Kind, as the skill describes it | Design emphasis | Guide |
|---|---|---|---|
| React Native | Mobile wrapper | Helper/event architecture | `react-native/SKILL.md` |
| Flutter | Mobile wrapper | Event-driven architecture | `flutter/SKILL.md` |
| Android | Native mobile custom UI | Tokenized sessions | `android/SKILL.md` |
| iOS | Native mobile custom UI | Delegate-driven lifecycle | `ios/SKILL.md` |

React Native and Flutter are the wrapper pair. The skill labels both as mobile wrappers and distinguishes them by architecture: React Native is organized around helpers and events, while Flutter is called event-driven. Each of these two guides comes with an example of a tokenized session join flow, found at `react-native/examples/session-join-pattern.md` and `flutter/examples/session-join-pattern.md`.

Android and iOS are the native pair. Both are described as native mobile custom UI, and the difference in the skill's wording lies in what it highlights: tokenized sessions for Android and a delegate-driven lifecycle for iOS.

A team whose product also targets browsers, desktops, a game engine or headless bots would leave these four guides and turn to the remaining five, which cover Web, macOS, Unity, Linux and Windows.